`token_lifetime_seconds` sets the token lifetime on a federation rule in Workload Identity Federation for the Claude API, and its starting value depends on how the rule is created. The Claude Console's Connect workload wizard fills in 600, while an API request that omits the field gets the default of 3,600 seconds. The wizard prefills the OAuth scope too. Both wizard values can be changed if a workload needs a different scope or lifetime:

```
oauth_scope=workspace:developer
token_lifetime_seconds=600
```